**Q: `shownCommand.acceptCommandMatched` is `false`. Meaning?**

In a `claude plugin install --json` result from Claude Code, `shownCommand` describes a marketplace-declared command that was displayed but not run. When its `acceptCommandMatched` field is `false`, the `sha256` you supplied through `--accept-command` doesn't match the command being displayed now.

Don't simply copy the new hash into your next run. Read the currently displayed command first. Once you're satisfied with it, re-run the install from your own terminal, passing that command's `sha256` to `--accept-command`. The flag requires Claude Code v2.1.271 or later and does nothing inside a Claude Code session.